**Q: My MCP server wrote the `requestState` itself, so I can trust it when it comes back on the retry, right?**

No. In the Multi Round-Trip Requests pattern of the MCP 2026-07-28 specification, `requestState` is the string a server hands out in an `InputRequiredResult` and receives again on the retry. It passes through the client, so a malicious or compromised client could alter it. Whenever a client request contains `requestState`, your server MUST treat it as attacker-controlled input.

If the state influences authorization, resource access or business logic, the server MUST protect its integrity, for example with HMAC or AEAD, and MUST reject state that fails verification. There is one narrow exception: integrity protection MAY be omitted only when tampering can cause nothing worse than the request failing.